An IT lead at an investment firm is rolling Claude out to staff, and the chief compliance officer asks him how the firm will keep a copy of what employees type and what the model replies.

Anthropic's guide "The AI investment firm" says the firm captures prompts and responses in its compliance archive, and it names two routes for getting them there. One is the firm's own cloud logging. The other is Anthropic's Compliance API, which is available on Enterprise plans. That condition matters for his choice, because the Compliance API route depends on the firm being on an Enterprise plan. The guide lists a record of the firm's AI use among the outcomes of its compliance and legal use cases.